An operations engineer at an online furniture store has a script that administers the company's Claude organization with a key sent in the `x-api-key` header. She extends it to list the machine identities and trusted login providers, and the key that works elsewhere is not accepted.

Those resources belong to Workload Identity Federation (WIF). Its service-account, federation-issuer and federation-rule endpoints share the `/v1/organizations` prefix with the rest of the Admin API, but they do not accept Admin API keys, for reads or writes. They require an OAuth token with the `org:admin` scope, granted only to users and service accounts with the admin role. With the latest `ant` CLI, she obtains one in a shell kept for administration:

```bash
unset ANTHROPIC_API_KEY
ant auth login --profile admin --admin
export ANTHROPIC_AUTH_TOKEN=$(ant auth print-credentials \
  --profile admin --access-token)
```

This sign-in also makes `admin` the active CLI profile until she switches back.